**I saw "canary" in the Code Modernization plugin's glossary. That's a gradual rollout of the new code to a few users, isn't it?**

Not in this plugin. In the Code Modernization plugin for Claude Code, a canary is a deliberate one-line break introduced into the new code. The tests are required to fail once that break is in place. The point is to prove that the tests are able to fail: if the code has been broken on purpose and everything still passes, those tests did not detect the change. It is a check on the tests, and it has nothing to do with releasing to users.